**Show output for background work in VS Code's new look**

Show output is a link that background work gained in the new look of Claude Code in VS Code with version 2.1.334 (December 1, 2026). It opened the live output along with Stop. The same release made background rows name their command and made monitor events show the line that was caught.